A department head notices that his programming students earn good marks yet go quiet when asked what their code does. Paula Vásquez-Henríquez, who teaches computer science at Universidad del Desarrollo in Concepción, Chile, said that over two years she saw more students pass tests without understanding their own code. She built Maieutic in response and won third place in Anthropic's Built with Opus 4.7 Claude Code hackathon. As of June 15, 2026, she was working on a PhD in Artificial Intelligence researching student–AI interaction patterns.

In her view, autocomplete delivers working code before students have finished forming the question, so the metacognitive loop, "the thinking-about-your-thinking that actually creates a programmer, never closes." Her conclusion was: "They graduate able to generate code but not reason about it." Maieutic addresses the problem from both student and instructor perspectives.